Daniel designs the interface of an iPhone app in which sales trainers run live sessions. His mockup shows every trainer-only button the moment the trainer opens the session, and the engineer reviewing it asks whether those buttons should appear so early.

The Zoom plugin for Claude, in the anthropics/knowledge-work-plugins repository, puts a check in between. In the host flow of its iOS Join/Start Pattern for the Meeting SDK, the backend first provides the host's `ZAK` and a role-aware signature, and the app calls the start path with the host token. The third step is to "validate host-only feature permissions before showing controls."

Calling the start path is therefore not the cue to display host controls. Daniel's design needs the buttons to appear after the app has validated the permissions for those host-only features.